**Q: A friend of mine wrote something that would fit nicely in Anthropic's claude-tag-plugins project. I didn't write it, though. Is there a proper way to hand it in?**

Yes. Section 7 (Third-Party Work) of the project's Individual Contributor License Agreement v2.2 covers work that is not your original creation. You may submit it to Anthropic, PBC separately from any Contribution, the agreement's term for original work you submit yourself. Identify the complete details of the work's source, and of any license or other restriction you are personally aware of, including but not limited to related patents, trademarks and license agreements. The work must also be conspicuously marked with this wording, where the brackets hold the third party's name:

```
Submitted on behalf of a third-party: [named here]
```